The Tone-by-Context Matrix in the guideline template of the Brand Voice plugin (Tribe AI, for Claude Cowork) rates contexts on formality, energy and technical depth. Cold outreach is medium formality, high energy and low depth, with the principle "Hook fast, earn attention". Discovery calls are medium formality, medium-high energy and medium depth, under "Ask more than tell". Follow-up email is medium formality, medium energy and low-medium depth, guided by "Add new value each touch".